A developer who wants an October 2026 reliable knowledge cutoff at half the base price of Claude Opus 5.6 ($4 / $20) can find it at $2 input and $10 output per million tokens with Claude Sonnet 5.6. Like Opus 5.6, Sonnet 5.6 offers 1M tokens of context, a 128K output limit on the synchronous Messages API, adaptive thinking that is always on, and a Claude API default effort of `medium`.